Active is one of the three feature states that SEP-2596 (created 2026-04-17) defines for the Model Context Protocol (MCP) specification, alongside Deprecated and Removed. A specification feature is always in exactly one of these states. An Active feature is part of the Current specification revision and has no planned removal. Implementers are expected to implement it according to the feature's normative requirements.